**Will my session go idle while a workflow run is in progress?**

*New to Managed Agents here. My agent starts a long workflow and then has nothing to say. Does the session drop to idle while it waits?*

Mostly no. In Claude Managed Agents (beta), a dynamic workflow run is a job the agent starts that uses its own session threads. As long as such a run is running, the session's status stays `running`.

One exception exists. The session can emit `session.status_idle` with the stop reason `requires_action` when no thread is working and one of them is waiting on your client. That idle is a request for your input, so answer what is pending. This applies to runs that are running; a paused run does not hold the session in `running`.